To see the code that turns `diagnostics` into a tool in the support-desk example of anthropics/single-agent-loop-kit, open `as-tool-diagnostics.diff`, which produced variant v1 and applies to the current example. The evidence for each subagent's verdict is in `plan/inventory.tsv`, one row apiece. The first token estimate rests on two pre-baseline conversations in `results/probe/`. For the verdicts, the eval with its gaps, the break map, the baseline run and the single change, read `plan/PLAN.md`. These files, plus a results folder per variant, make up the as-tool example run.